**Recognizing an unconnected MCP Inspector (version 1)**

A browser screen with the status "Disconnected", a "Connect" button, a transport type and a command (STDIO and `uv` in the Claude Academy example) means that the Model Context Protocol (MCP) server has not been connected yet. That screen is the opening dashboard of version 1 of the MCP Inspector, included with the Python MCP SDK. Version 2, which `mcp dev` now launches, connects through a switch on the server's card instead of that button.